**Q: Where does the ideal-customer profile come from in lead-finder (Anthropic's Small Business plugin)?**

It comes from the owner's own customer data. The lead-finder skill, which builds prospect lists, tells Claude to derive the profile from that data and then ask the owner whether it matches. The skill's gotchas file gives this example:

```
Claude: [reads 340 customers from QuickBooks, ranks by value, compares quartiles]
        "Your best customers are commercial property managers with 3 to 15
        buildings inside 25 miles, who came by referral. Your worst are
        residential emergency calls from search ads. Does that match?"
Owner:  "Yes — but over 15 buildings they go to the big regional firms."
```

The owner still contributes knowledge, here about which accounts go to larger competitors. In the file's words, "The owner's job is to correct the profile, not to invent it."